A customer-support triage tool behaves one way on a developer's laptop and another way on the server. She suspects the two machines load different releases of the library that calls Claude, and so far she has been guessing from old install notes.

The Anthropic Python SDK (the `anthropic` package) can report this directly. Its `__version__` attribute gives the version being used at runtime:

```python
import anthropic

print(anthropic.__version__)
```

Running these lines inside the triage tool on both machines shows what each process actually loaded. The major version number carries extra information, because the SDK's requests use the Claude API version that was current when that major version was released. Version 2.0.0 is the first to use `2026-10-21`, so a laptop on 2.0.0 and a server on an earlier major version would be using different API versions.